**I assumed a free teacher plan would be a stripped-down chatbot. What actually comes with Claude for Teachers?**

It comes with a good deal more than chat. Claude for Teachers, which is free for verified US K-12 educators through July 30, 2028, gives you Pro-level features, and Claude Code and Claude Cowork are both included.

Several additions are specific to education. You get teaching skills for lesson planning and differentiation that are grounded in learning science. You also get education connectors from partners that include MagicSchool, TeachFX, and Canva for Education. FERPA-aligned protections are part of the offering as well.